# How to work through a quarterly estimate the way the tax-season-organizer example does

Anthropic's Small Business plugin, published in the GitHub repository anthropics/knowledge-work-plugins, contains a skill called tax-season-organizer. The skill comes with a worked example of a quarterly estimated tax calculation for a made-up sole proprietor, a freelance graphic designer named Sarah, who asks how much she should pay for Q2. The example runs in four steps.

1. **Pull the year-to-date P&L from QuickBooks.** The P&L (profit and loss report) supplies gross income and operating expenses. Subtracting expenses from income gives net ordinary income. For Sarah, USD 48,000 minus USD 12,500 leaves USD 35,500 for January 1 through March 31, 2025.
2. **Ask about prior estimated payments.** Before any tax is calculated, the user is asked, "Have you made any estimated tax payments so far this year?" The answer is needed because earlier payments are subtracted from the estimated annual liability. Sarah reports paying USD 2,000 in April for Q1.
3. **Calculate the estimate.** First-quarter net profit is multiplied by 4 to get an annual figure, here USD 142,000. The example calls this a rough annualization and warns that income may be seasonal. Self-employment tax and federal income tax are estimated from that figure and added together to give the total annual liability. The next payment is that total, less payments already made, divided by the quarters that remain, which is 3 for a Q2 estimate. Sarah's result is (USD 49,097 − USD 2,000) ÷ 3 = USD 15,699.
4. **Deliver a summary.** The user receives the figures in a written document.

The plugin states that it does not provide financial, tax, legal, or HR advice, and that the user, and where appropriate a qualified professional, should review its outputs before use.